**We run a store with bundles and many variants. Does the Subbly plugin offer batch operations, and what else is there for orders and customers?**

Yes, the Subbly plugin in the Claude marketplace lists batch tools: `batch_bundle_items`, `batch_collection_items`, `batch_order_shipping_items` and `batch_variants`. Going by their names, they address bundle items, collection items, order shipping items and variants. For your bundles, the plugin also includes `create_bundle`. On the order and customer side, the tool list shows `cancel_order`, `change_customer_balance` and `create_address`. Subbly describes itself in its listing as an all-in-one ecommerce platform for launching, running and growing ecommerce or subscription ecommerce businesses with AI, and these tools appear alongside its subscription and archive tools.